**`OfString` and the container id that can't be skipped**

`OfString` on `anthropic.MessageCreateParamsContainerUnion` passes a container id back to the Claude API from Go. After a pending programmatic tool call, meaning a `ToolUseBlock` for a tool that sets `AllowedCallers`, this value is required on the next request. Leave it out and the API rejects that request. The union is assigned to `Container` on the non-beta `anthropic.MessageNewParams`.

```go
next.Container = anthropic.MessageCreateParamsContainerUnion{
    OfString: anthropic.String(id),
}
```